**Isn't tool use just two requests: one for the call, one for the answer?**

*My Java code sends the results once and then prints the reply.*

Two requests aren't always enough, because tool results can be followed by further tool requests from Claude. A manual flow in the Anthropic Java SDK (beta Messages API) therefore repeats for as long as the stop reason, the value saying why the response ended, is `BetaStopReason.TOOL_USE`.

```java
BetaMessage response = client.beta().messages().create(createParamsBuilder.build());

while (response.stopReason().map(BetaStopReason.TOOL_USE::equals).orElse(false)) {
    // Run the tools, then add the response and tool results to createParamsBuilder.
    response = client.beta().messages().create(createParamsBuilder.build());
}
```

`createParamsBuilder` is your beta `MessageCreateParams.Builder`, reused so the conversation grows on every pass. The `orElse(false)` call ends the loop if no stop reason is present. Read the final text after the loop exits.